**Our gateway setup for Claude Desktop uses `inferenceCredentialKind: "interactive"` plus `inferenceGatewayOidc`. I heard that's deprecated. Do we have to change it right now?**

It is deprecated, but nothing forces an immediate change. In Claude Desktop on 3P, `inferenceCredentialKind` chooses the credential source, and `inferenceGatewayOidc` is the "Gateway SSO IdP (OIDC)" setting. For the gateway provider, the deprecated combination of `"interactive"` and `inferenceGatewayOidc` will keep working, because the app reads it as `"external-idp"`. No end date has been set.

The replacement value looks like this:

```
inferenceCredentialKind: "external-idp"
```

Timing matters more than speed. Switch to `"external-idp"` only once every desktop in your fleet is on a release that reads that value. Until then, you can leave the existing combination in place.